**Decision guide: which `ClaudeAgentOptions` field fits the need?**

`ClaudeAgentOptions` configures a session in the Python Claude Agent SDK. The entries below pair a need with a field and the SDK version that introduced it.

**To limit what the agent can use, set `tools`.** Version 0.1.12 added it to control the base set of available tools, matching the TypeScript SDK. It had three modes:

```python
ClaudeAgentOptions(tools=["Read", "Edit", "Bash"])   # these tools
ClaudeAgentOptions(tools=[])                         # no built-in tools
ClaudeAgentOptions(tools={"type": "preset", "preset": "claude_code"})  # default Claude Code toolset
```

**To get a larger context window, set `betas`.** This option, also from 0.1.12, enabled Anthropic API beta features. At that version it supported `"context-1m-2025-08-07"`, a beta for an extended context window.

**To adjust how deeply Claude thinks, set `effort`.** Version 0.1.36 added it for thinking depth, with the values `"low"`, `"medium"`, `"high"` and `"max"`.

**To cap cost, set `max_budget_usd`.** Since version 0.1.6 it has defined a session's spending limit in USD. Exceeding the limit terminates the session automatically, as a guard against unexpected costs.

**To be able to take edits back, set `enable_file_checkpointing`.** Version 0.1.15 added it together with `rewind_files(user_message_id)` on `ClaudeSDKClient` and `Query`. The pair reverts a session's file changes to a specific checkpoint, which helps when trying alternative approaches or recovering from unwanted modifications.